**Calling Get Cost Report with curl**

Get Cost Report, `GET /v1/organizations/cost_report`, is a Claude API endpoint that returns an organization's Claude API costs in USD, aggregated into daily buckets. A curl call needs only the URL, two headers and a start time:

```bash
curl -G https://api.anthropic.com/v1/organizations/cost_report \
    -H 'anthropic-version: 2026-10-21' \
    -H "Authorization: Bearer $ANTHROPIC_API_KEY" \
    -d 'starting_at=2024-10-30T23:58:27.427722Z'
```

The endpoint belongs to the legacy Usage and Cost API. New integrations should call `GET /v1/organizations/analytics/cost` in the Usage and Cost Analytics API instead.